Capped, jittered backoff is the retry policy for an eval runner that tests a Claude-powered app and receives a 429 (rate limit) or overloaded error. The runner pauses before trying again, varies the length of that pause (the jitter), and gives up after a fixed number of attempts. It never retries in a loop with zero delay. Such a loop multiplies cost invisibly while the account is rate limited, and it can turn one transient 429 into a torn-down batch.